**Weird one: I declared a tool named `Bash`, and Claude Sonnet 5.5 asked for `bash`. My run crashed. Did I define the tool wrong?**

Probably not. Claude Sonnet 5.5 occasionally calls a declared tool by a name that differs only in letter case, and `bash` for `Bash` is exactly that pattern. It can also pass a parameter your tool defines under a slightly different name. The thing to change is your harness, the code that receives tool calls and executes them. It shouldn't treat a near-miss like this as a fatal error. Have it either accept the call when the match is unambiguous, or send back a `tool_result` with `is_error: true` that states the exact name it expected.